Letting teams draw on structured enterprise knowledge from wherever they work, while preserving data privacy, is the purpose that the Atlassian listing in the Claude marketplace states for its connector. The listing says this is done by "leveraging Atlassian's open, interoperable Teamwork Graph foundation." The product making use of Teamwork Graph in this way is Atlassian's Rovo MCP Server.